After an hour of comparing strings character by character, Oluwaseun Adeyemi is certain that there is no typo. His subtitle-timing tool for a film archive still gets rejected whenever it asks Claude for an experimental feature.

Spelling is only one of the reasons that the Claude API turns down a beta, which is an experimental feature enabled through the `anthropic-beta` header. Access is the other. When an organization lacks access to a beta, the API returns the same `400` error, of type `invalid_request_error`, that it returns for an invalid name. A perfectly typed name can fail in exactly this way.

Since the value matches the documented name, more proofreading won't help. His next question is whether his organization has access to that beta. In the meantime, the error message itself suggests trying the request again without the header.